**Q: If my Claude Code mod denies a tool call, does the user still get a permission prompt? And who sees the message I put in `deny`?**

When a `tool.call` hook returns `{ deny: '...' }` without calling `next`, it answers the event itself. The command doesn't run, and no permission prompt appears.

Claude reads the `deny` text, so write it as an instruction Claude can act on. A message that names an alternative gives Claude a next step, as in this hook that refuses every Bash call:

```javascript
on('tool.call', { tool: 'Bash' }, async () => {
  return { deny: 'Bash is turned off in this project. Use the file tools.' }
})
```

Skipping `next` short-circuits the chain of handlers, so later mods and Claude Code's own behavior don't run for that call either.